**Shrinking a long conversation into a summary**

Ravi builds a writing companion for novelists, whose chats with Claude run for weeks. His workaround is to ask for a recap in an ordinary message and paste it over the old history himself.

The beta Messages API offers the optional `compaction` parameter for this. When it is set on `POST /v1/messages`, the request becomes a compaction request: the conversation in `messages` is summarized, and the response holds only the resulting `compaction` block, with `stop_reason` `"compaction"`. There is no ordinary reply to show the novelist from that call. In later requests, Ravi sends the `compaction` block first in `messages`, in place of the messages it summarizes, followed by the new turns. The parameter cannot be combined with `context_management`, so he must leave that one out of the compaction request.